**How comments are stored and anchored in the docx skill**

Anthropic's anthropics/skills GitHub repository includes a skill named docx, a set of instructions and scripts that Claude loads to create, read and edit Word documents. The skill treats a `.docx` as a ZIP archive of XML files, and according to the skill, adding comments to that archive requires six cross-linked files. To create them, the skill provides a helper, `scripts/comment.py`, whose path is relative to the skill's directory.

When it runs, the helper writes four comment parts:

- `comments.xml`
- `commentsExtended.xml`
- `commentsIds.xml`
- `commentsExtensible.xml`

Alongside these it writes the relationships and the content-type overrides. The caller does not choose an ID for the new comment, because the script assigns comment IDs automatically.

Creating these files is only the first half of the job. A comment also needs an anchor, meaning markers in the body of the document that tie it to a specific piece of text. The body lives in `word/document.xml`, and the anchor consists of three elements: `<w:commentRangeStart>`, `<w:commentRangeEnd>` and `<w:commentReference>`. After writing the comment files, `comment.py` prints a snippet containing these elements, which must then be added to `word/document.xml`.

This split explains a result that can look like a failure. Between running the script and placing the markers, the comment exists in the package but is not visible. It appears only once the printed snippet has been placed in `word/document.xml`.